**Neither side gave a number**

Your wait tool entry omits `max_wait_seconds`, and Claude's `wait` call omits `timeout_seconds`. Nothing now bounds the pause, so think about adding a cap yourself, bearing in mind that the cache is lost once a pause exceeds its lifetime. Had both been present, the lower one would apply. Either way, expiry frees only that one pause: another `wait` can follow, and a job that never completes is abandoned only by ending its call. This is the time limit on a held wait call in Claude API async tools, on supporting models.